Four areas of an Agent Skills integration need attention before it can run on the Claude API's non-beta Skills response shapes. Request headers lose the beta value. Field names change, with `latest_version` becoming `latest_version_id`, for example. Saved epoch-microsecond versions give way to version IDs like `skver_01AbCdEfGhIjKlMnOpQrStUv`. Delete calls need a review, since removing a Skill now takes every version with it. Together these make up the migration off the `skills-2025-10-02` beta, whose header is `anthropic-beta: skills-2025-10-02`.